A help desk technician at a university press is writing a short guide for staff. She needs to describe what colleagues will notice when they try to use Claude on a document or message that the organization has put off limits.

With label blocking in Claude Enterprise, where an Owner chooses Microsoft Purview sensitivity labels that Claude won't act on, the result depends on where the attempt happens. When Claude tries to open a blocked file or email through the Microsoft 365 connector, it is Claude that gets a notice instead of the content. In the add-ins for Office apps (Claude for Excel, PowerPoint, Word, and Outlook), the person sees a message that Claude is unavailable for that document or email. Her guide therefore needs two entries, one for the connector and one for the add-ins.